**Writing a validator for Claude `search_result` blocks. Full field list with types, please.**

There are six fields, four of them required.

| Field | Type | Required | Notes |
| --- | --- | --- | --- |
| `type` | string | Yes | Exactly `"search_result"` |
| `source` | string | Yes | URL or other stable identifier |
| `title` | string | Yes | Descriptive title of the result |
| `content` | array | Yes | Text blocks holding the content |
| `citations` | object | No | Has a boolean `enabled`; disabled by default |
| `cache_control` | object | No | For example `{"type": "ephemeral"}` |

Your validator should also confirm that each `content` item has `type` set to `"text"` and a non-empty `text` string, and that every search result in one request uses the same citation setting.